Twenty-four tools make up the tool list of one SEO plugin in the Claude marketplace. That list includes `audit_site` and `research_keywords`, plus several names that begin with "inspect", such as `inspect_domain`, `inspect_keyword`, `inspect_page`, `inspect_search_visibility` and `inspect_serp`. The plugin behind these tools is OpenRush, which a user connects to Claude for keyword research, competitor analysis and checks of live Google search results.